**Q: A colleague mentioned a "bootstrap server" for Claude Desktop. What is it, and what ends up on the device?**

A bootstrap server is one of three ways to deliver configuration to Claude Desktop on third-party (3P), the standard app running in third-party inference mode. It is an HTTPS endpoint that your organization operates, and the settings live there. Devices get only a minimal profile containing the bootstrap keys: `bootstrapUrl`, and optionally `bootstrapOidc` or request headers. At sign-in, the endpoint returns that user's configuration. Because the server keys its response to the signed-in user, two people can receive different values. Deploy the minimal profile before the app so that users land in the third-party deployment the first time they open Claude.